**Can I stack several filters in one Claude usage report request?**

*I want hour-by-hour batch usage for a single model on one day. I figured I'd have to download everything and filter client-side.*

No client-side filtering is needed. The `/v1/organizations/usage_report/messages` endpoint (legacy Usage and Cost API, Claude Console organizations) takes filters as query parameters ending in square brackets, and a single request can carry several:

```bash
curl "https://api.anthropic.com/v1/organizations/usage_report/messages?\
starting_at=2025-01-15T00:00:00Z&\
ending_at=2025-01-15T23:59:59Z&\
models[]=claude-opus-5-6&\
service_tiers[]=batch&\
context_window[]=0-200k&\
bucket_width=1h" \
  -H "anthropic-version: 2026-10-21" \
  -H "x-api-key: $ANTHROPIC_ADMIN_KEY"
```

This returns hourly usage restricted to the model `claude-opus-5-6`, the `batch` service tier and the `0-200k` context window. Watch the spelling: `models[]` and `service_tiers[]` are plural, while `context_window[]` is singular.